The Claude minimum age requirement is Anthropic's rule that every user must be at least 18 years old. It covers both creating a Claude account and using one. In the Claude mobile app, a person whom the device's app store (App Store or Play Store) has identified as under 18 sees a message about the requirement and may be unable to create an account or sign in to an existing account.